To cap spending on her bike-repair advice bot, Thandi lowered the reasoning allowance on Claude Haiku 4.5 and assumed that thinking would stop at that number. Some replies reasoned past it, and others used far less.

That's how extended thinking (thinking type `"enabled"`, deprecated) works on the Claude API. `budget_tokens` isn't enforced when it's used up, so Claude Haiku 4.5 can fall short of the value or go over it. The hard limit is `max_tokens`, and Thandi should set that field when she needs a firm ceiling.

She can't push it all the way down, though. With extended thinking, `max_tokens: 0` returns a 400 error, so cache pre-warming isn't possible on these requests. Without interleaving, `max_tokens` must also stay above `budget_tokens`, whose minimum is 1,024 tokens.